For a quarterly review, a reliability analyst needs a reference point for how quickly an agent can produce a useful first read of an outage. Sachin Malhotra of Anthropic's Continuous Integration team gave two figures for his team's on-call agent, built on Claude Tag, in an article dated August 18, 2026. By his account, Claude posted its first evidence-grounded analysis a median of 14 minutes after an incident opened. In the fastest cases, it named the root cause within 4 minutes in its first report. The 14 minutes is a median and the 4 minutes describes only the best cases, and both describe Anthropic's own CI incidents. Malhotra said the real savings came from this investigation work, more than from filtering alert noise.